Priya, a developer at a logistics firm, keeps a spreadsheet where admins are supposed to note every Claude setting they flip. Half of them forget, so she wants a script that builds the log automatically.

The Compliance API's activity feed fits: `GET /v1/compliance/activities` returns a paginated list of activities. A `ClaudeOrganizationSettingsUpdated` activity has an `updates` array with one entry per changed organization setting. An entry carries a `type` that names the setting, plus `current_value` and `previous_value`:

```json
{
  "type": "ask_your_org_enabled",
  "previous_value": false,
  "current_value": true
}
```

Both value fields are optional and nullable, so her parser must tolerate missing and null values. What null means depends on the setting. She should also keep paging until `has_more` is `false`, because a page can hold fewer than `limit` activities while more remain.